A coding assistant on Claude Fable 5.2 injects a reminder into each turn and strips it out on the next one. Requests began failing with 400 errors. An engineer switched to having the API discard the stale reasoning, watched the error rate fall to zero, and proposed closing the ticket.

The ticket should stay open. The errors came from preserved thinking, the Claude API check that each replayed `thinking` block matches the conversation that produced it. Opting in to `drop_block` doesn't repair that mismatch. It exchanges a visible failure for the silent loss of the reasoning after the edit point, and the Claude Fable 5.2 migration guide calls it a stopgap. The stripped reminder is still an edit to earlier turns. This cause is a one-time fix: change the harness to an append-only form, so that content already sent stays as it was and the thinking blocks remain valid.